**Questions and answers: "Continue with Claude" when adding a connector**

*What is this option for?* Some remote MCP connectors with a Verified listing let you use your Claude account as the login for the developer's product. The feature is in beta. As you add the connector in Claude, you can open a new account with that product or link one you already hold, and afterward your Claude account signs you back in.

*What will I see?* On a supported plan and app, the first thing is a dialog box that asks **How do you want to sign in?** It offers **Continue with Claude**, for signing up or signing back in with your Claude account, and **Use a different login**.

*Can I keep my existing login?* Yes. **Use a different login** opens the developer's usual login page.

*Which Claude apps show the dialog box?* It appears in Claude Desktop and on claude.ai, including claude.ai opened in a phone's browser. The Claude mobile apps don't show it, regardless of your plan.

*Does it matter where I add the connector from?* The dialog box appears for starting points such as the connector's listing in the Connectors Directory, a connector suggestion in a chat, in Cowork, or on the **Code** tab, and a plugin that includes the listing's server address.

*What if no dialog box appears?* You can still connect. In that case you sign in through the developer's login page, as you would for any connection without this option.